Prompt caching on tool results does not force a Claude agent off the automated loop. Before a result goes back to Claude, the SDK tool runner (beta) gives your code the chance to change it, so you can attach `cache_control` there. The same opening serves an agent that needs to transform what a tool such as `get_weather` produced. This ability to mutate the result is called result modification, and it is an SDK helper feature.